**Q: We're moving our Claude Managed Agents setup to a self-hosted sandbox. I assume I can still attach files and a GitHub repo to a session and have Anthropic mount them, right?**

No. The `file` and `github_repository` session resources belong to cloud environments in Claude Managed Agents (beta), where Anthropic runs the sandbox and manages the mounting. A self-hosted sandbox runs on your own infrastructure, and those two resource types are among the features you give up by choosing it.

Both jobs become yours. You stage the agent's input files yourself, and mounting your GitHub repository is also your responsibility. If you want Anthropic to handle file and repository mounting, and your tools don't have to run on your own machines, stay with a cloud environment.